Student messages that signal self-harm or mental distress carry nuance and complex language, and the off-the-shelf moderation solutions in use at the K-12 platform MagicSchool struggled with them, according to the company's Keanon O'Keefe. MagicSchool responded by having a language model evaluate messages for those two concerns specifically, a role it calls an LLM Judge. The model it began using for that role is Claude Haiku 4.5.